**If students and faculty become fluent with AI, doesn't deep subject knowledge become sort of obsolete?**

Claude Academy's course on teaching AI Fluency takes the opposite position. One of the key takeaways of its lesson "AI's impact and your discipline" is that "AI Fluency amplifies rather than replaces disciplinary expertise." Disciplinary expertise here means an understanding of a field's core values, methods, and ways of thinking. The same lesson treats that expertise as essential for navigating AI's disruptions and counts it as part of the foundation for integrating AI meaningfully. So becoming fluent with AI extends what subject knowledge can do, and the subject knowledge is still needed.